Reviewers can find a sender's identifier inside the Transcript itself if the request carried one. Under the Enterprise Frontier Safeguards beta, Transcripts are part of what a team examines when it investigates a Safety Case, a potential policy violation found by automated safety monitoring. An opaque ID sent with the request is returned there, which helps tie the message to whoever sent it. The place to put that ID is `metadata.user_id`.